Uploading a skill of your own to Claude hides it from coworkers until you choose to share it, but it does not hide it from the organization entirely. Skill names and sharing status are shown to admins. If you are on an Enterprise plan, the files that make up your custom skill can also be downloaded by your organization, and the credential it uses for this is an Enterprise Admin API key.